`TryPick` accessors on `TextCitation`, the citation union in the Claude API C# SDK, are an alternative to writing `switch (citation.Value)`. Five exist:

- `TryPickCitationCharLocation`
- `TryPickCitationPageLocation`
- `TryPickCitationContentBlockLocation`
- `TryPickCitationsSearchResultLocation`
- `TryPickCitationsWebSearchResultLocation`

Watch the spelling in the last two names. The search result and web search result accessors use the plural `Citations`, while the character, page and content block accessors use the singular `Citation`.